**Predictable failures for async results on message threads**

Some async tool results are known to fail on a Claude Messages API message thread. Both running results (call in progress) and late results (sent afterward) fail when a `tool_addition` block defined the tool, or when the response before them left a server tool call, MCP connector call, or run of Claude's code unfinished. Late results also fail if the thread begins at a `compaction` block, or if `tools` includes a server tool and the response ended the turn. Each case is expected to return 404 `thread_not_found`.